# Worked example: recording an archived MCP tunnel in an inventory

A team keeps a table of its MCP tunnels and updates a row after each call to the Claude Admin API's Archive Tunnel endpoint, which is in beta and deprecated. A call returns this `BetaOrganizationTunnel` object with status 200:

```json
{
  "id": "tnl_01Hx9Kp2RtQvMn3sWbYdLcF8",
  "archived_at": "2024-11-01T23:59:27.427722Z",
  "created_at": "2024-10-30T23:58:27.427722Z",
  "display_name": "Production",
  "domain": "a1b2c3d4.tunnel.anthropic.com",
  "type": "tunnel",
  "workspace_id": "wrkspc_01AbCdEfGhJkLmNpQrStUvWx"
}
```

All seven fields of the object appear here. The table needs no column for `type`, because its value is always `"tunnel"`. The `id` identifies the row.

For `display_name`, the team allows up to 255 characters, matching the 1–255 range of this human-readable name. The column must accept `null`, which is returned when the name is unset or withheld. This tunnel's name is `Production`.

The `workspace_id` column is nullable too, since a tunnel in the default Workspace may have `null` there. This tunnel belongs to the Workspace `wrkspc_01AbCdEfGhJkLmNpQrStUvWx`. The team never has to handle a transfer, because tunnels do not move between Workspaces.

A uniqueness constraint suits the `domain` column, and it can cover archived rows as well as active ones. Anthropic assigns each tunnel a globally unique hostname and never reuses it, including after archival. No future tunnel will have `a1b2c3d4.tunnel.anthropic.com` as its `domain`, so this historical row cannot collide with a new one.